An insurance agent checks his commission statement every month, and he wants the check he did in June to work again in July. In Anthropic's Small Business plugin, the build-agent skill's gotchas file warns against hardcoding the example. A skill built around one specific run works exactly once; the next month it gives nonsense, and the owner never opens it again. The bad version names the run itself:

```
Pull the Continental commission file for June and match against the
34 policies booked.
```

The good version describes the recurring task:

```
Pull the current month's carrier commission file from the statement email.
Match every line against policies booked in the CRM for that period.
```

The sequence, the sources and the rules stay fixed. The month, the carrier and the counts are left to vary.